**Console walkthrough: poking at a message object in the Claude Ruby SDK v2**

A few minutes in a Ruby console show how v2 of the SDK (the first version on API version `2026-10-21`) models messages. `Anthropic::MessageParam` is now a union, meaning a name that stands for any of three classes: `Anthropic::UserMessageParam`, `Anthropic::AssistantMessageParam`, and `Anthropic::SystemMessageParam`. `Anthropic::Beta::BetaMessageParam` has three classes of its own in the same arrangement. Plain hash messages are untouched, so the session below concerns instances only.

Start by building one through the union:

```ruby
message = Anthropic::MessageParam.new(role: :user, content: "Hello, Claude")
```

The result is an `Anthropic::UserMessageParam`, picked by `role:`. Leaving out `role:`, or giving anything outside the three roles, raises `ArgumentError`. Only keywords are accepted, so a hash goes in as `MessageParam.new(**hash)`. The direct route skips the role: `Anthropic::UserMessageParam.new(content: "Hello, Claude")`.

Now ask what it is:

```ruby
message.is_a?(Anthropic::MessageParam)   # => false
[message].grep(Anthropic::MessageParam)  # still matches
```

`is_a?` says no, while `grep` and a `when Anthropic::MessageParam` branch continue to match. PHP has the same negative result with `instanceof MessageParam`.

Next, look for the role:

```ruby
message[:role]            # => nil
message.to_h.key?(:role)  # => false
message.role              # returns the role
```

An instance created with `.new` exposes its role through the method alone. That explains the migrated idiom for a list:

```ruby
typed = messages.grep(Anthropic::MessageParam)
roles = typed.map(&:role)
```

One last check concerns the beta classes. `clear_at` and `output_config` exist only on `BetaSystemMessageParam`. Calling either on a user or assistant message gave `nil` in earlier versions and raises `NoMethodError` in v2.